Verifier subagents are separate agents that start with a fresh context and check work produced during a run. On long-running Claude Fable 5 tasks, they tend to outperform self-critique, in which the working agent reviews its own output. The prompt for a long run should make self-verification explicit: tell Claude Fable 5 to set up a checking method and to use subagents to verify its work against the specification.